**Q: How do I authenticate a curl call that updates a vault credential on Claude Platform on AWS? Bearer header with my Anthropic key?**

The example for Claude Platform on AWS doesn't use a Bearer API key. It signs the beta Update a Credential request with AWS SigV4, using your AWS credentials. Three curl arguments handle it:

```bash
--aws-sigv4 "aws:amz:$AWS_REGION:aws-external-anthropic" \
--user "$AWS_ACCESS_KEY_ID:$AWS_SECRET_ACCESS_KEY" \
-H "x-amz-security-token: $AWS_SESSION_TOKEN"
```

The first turns on SigV4 signing and names your region along with `aws-external-anthropic`. The second supplies the access key ID and secret access key, joined by a colon. The third sends the session token as a header.

Together they take the place of `Authorization: Bearer $ANTHROPIC_API_KEY`, the header in the `https://api.anthropic.com` example. The AWS request goes to `https://aws-external-anthropic.$AWS_REGION.api.aws/v1/vaults/$VAULT_ID/credentials/$CREDENTIAL_ID` and still includes `anthropic-beta: managed-agents-2026-04-01`.